**Q: Now that a message from the home screen starts a task, how do I rein in what Claude is allowed to do there? I administer Claude Desktop on 3P.**

Use the configuration keys that govern tools, folders, and scheduling. Under Unified Claude in Claude Desktop on third-party platforms (3P), a task is a conversation in the Claude tab where Claude has more tools than in a chat, such as creating and changing files in attached folders and creating scheduled tasks. Settings that limit a task include:

- `disabledBuiltinTools`
- `builtinToolPolicy`
- `allowedWorkspaceFolders`
- `scheduledTasksEnabled`

These continue to apply with Unified Claude on. Don't reach for `coworkTabEnabled` or `chatTabEnabled`, because the app ignores them when `desktopHome` is set or Unified Claude is on by default.